Half the fields from one system came through in Priya's meeting prep, and the rest did not. As the firm's operations lead, she asks why the tool didn't simply try again.

The pre-meeting skill of Anthropic's Claude for Financial Advisors plugin has a rule for this. Each data source is read by a subagent, and a subagent that could fill only some fields may return `PARTIAL`. The skill tells Claude to use that return as far as it goes. Filled fields go in as returned, and each unfilled field is marked "— pending [connector]" with the reason the read gives.

Claude is told never to re-read to fill the blanks. A read stops at `PARTIAL` only where going on would take a write, which no read in this skill makes, or where every call returned an error, which a second read would only meet again.